`$page->pagingEachItem()` iterates over a whole paginated Claude API list in the Anthropic PHP SDK. It makes further network requests to fetch the items of the current page and every page after it. `$page` is the value that a list method returns, here the beta method for message batches:

```php
$client = new Client();

$page = $client->beta->messages->batches->list(limit: 20);

foreach ($page->pagingEachItem() as $item) {
    echo $item->id, PHP_EOL;
}
```

When the current page alone is wanted, loop over `$page->getItems()` instead.